Helen looks after forty developer laptops at an engineering consultancy, and she has been emailing reminders asking everyone to keep old assistant conversations for the same length of time. Claude Code can apply one period centrally. Setting `cleanupPeriodDays` in managed settings gives every machine an identical retention period for local transcripts.

Setting the key is half the job. To check that machines actually run the retention sweep with her value, Helen collects the `retention_sweep` OpenTelemetry event from Claude Code and compares what each machine reports, including its `period_days`, with what she configured.

One limit remains. The sweep does not cover every path, so some local Claude Code data stays on a machine until someone deletes it.